**Q: I thought an `mcp_toolset` only did enable/disable settings. Is there any support for caching, or for freezing the server's tool list?**

Both exist as optional fields. In the MCP connector (beta, Messages API), the `mcp_toolset` entry in the request's `tools` array configures a remote Model Context Protocol server's tools. It also accepts `cache_control`, an object that sets a prompt caching breakpoint for that toolset.

For freezing, the toolset has its own `tools` array, distinct from the request-level one, which holds a pinned copy of the server's tool list. A server can change its tools at any time, and pinning keeps such a change from altering what Claude receives partway through a conversation. Pinning requires the `mcp-client-2026-09-15` or `mcp-client-2026-11-21` beta header. The `mcp-client-2025-11-20` header doesn't support it.